**Q: My repo has an AGENTS.md but no CLAUDE.md. I was told Claude Code ignores AGENTS.md, so do I have to copy it into a CLAUDE.md?**

That advice is out of date. Claude Code 2.1.277 (September 18, 2026) added AGENTS.md support: in a project with no CLAUDE.md, Claude Code reads AGENTS.md instead for its project instructions. Your repository fits that case, so you don't need a copy.

The condition is that the project has no CLAUDE.md, since AGENTS.md is read in its place. To change the behavior, open `/config` and look under "Project instructions". Run `claude --version` to confirm that you have 2.1.277 or later.